**My agent runs for hours on the Claude API and the history keeps growing. What am I supposed to do when it gets near the limit?**

Use server-side compaction. On Claude Platform, it is the primary strategy for context management in long-running conversations and agentic workflows.

The limit you are approaching is the context window, which is all the text the model can reference while generating a response, including that response. In standard Claude API requests, every user message and assistant response accumulates in the window and earlier turns are preserved completely, so a conversation that keeps growing eventually approaches the limit. For a long chat or a multi-step agent like yours, server-side compaction is the first feature to reach for.